Sidekick, Shopify's AI assistant for merchants, uses Claude to handle questions asked in natural language. According to Anthropic's "The Enterprise AI Transformation Guide for Retail," Claude translates complex requests from merchants into actionable insights. Part of that work is converting the questions into ShopifyQL queries, which previously required technical expertise.